Signing out of Claude for M365 does not remove two identifiers that add-in versions from early December 2026 saved: the Claude account's ID and a one-way hash of the Entra ID object ID last seen on the device. Current versions make no use of them and do not refresh them. Both remain among the add-in's settings in local storage, the store scoped to the browser profile.